On iOS, the recommended way to reduce the download size of a Zoom SDK app needs no setup by the developer. When an app ships through the App Store, each device receives just the architecture slice it requires. The result can be checked in Xcode by opening Window → Organizer → Archives → App Thinning Report. This automatic App Store process is App Thinning, the iOS method named in the SDK Size Optimization guide of the Zoom plugin in Anthropic's `knowledge-work-plugins` repository.